Tomás, a freelance C++ developer, built his own meeting window for a client's Windows app, yet Zoom's standard window keeps appearing whenever a meeting starts. He wants only his own interface to show.

The missing piece is a flag. In the Zoom Meeting SDK for Windows, Custom UI mode, where the app supplies the meeting window, is enabled during SDK initialization. Tomás has to set `ENABLE_CUSTOMIZED_UI_FLAG` on the `InitParam` before he calls `InitSDK`:

```cpp
InitParam initParam;
initParam.strWebDomain = L"https://zoom.us";
initParam.emLanguageID = LANGUAGE_English;

// CRITICAL: Enable Custom UI mode
initParam.obConfigOpts.optionalFeatures = ENABLE_CUSTOMIZED_UI_FLAG;

SDKError err = InitSDK(initParam);
```

Without this flag, the SDK creates its own default meeting window, which explains what Tomás saw. Once the flag is set, the SDK creates no UI at all, and his app must provide everything. The Zoom plugin's Custom UI architecture page marks the line as critical.